**A checklist with the test in the wrong place**

An engineer at a bike-sharing startup drafts a maintenance ticket for the job that manages the company's Claude workspaces: "1. Make new secret. 2. Remove old secret. 3. Deploy. 4. See if it works."

The order needs fixing. The job uses an Admin API key, the credential that lets a program manage members, invites, and workspaces through the Admin API. When replacing such a key, whether it's a Console Admin API key or an Enterprise Admin API key, switch the program to the new key and check that its calls succeed before deleting the old key.

The switch means sending the new key in the `Authorization` header (the `x-api-key` header also works for a key):

```
Authorization: Bearer <credential>
```

The corrected ticket reads: create the key, deploy the job with it, confirm that its calls succeed, and then delete the old key.